**Q: I'm new to Claude Code and I want it to check its own work before it says a task is finished. Is there a template for that instruction?**

A: Anthropic's AI-native SDLC playbook (Louis Claxton, August 21, 2026) gives an example block for CLAUDE.md, the project instruction file that steers the agent. It names three checks, each paired with the result that counts as passing: a build, a test run and a lint run.

```markdown
## Verifying your work

- Build: make build (must finish with "Build succeeded")
- Test: make test (all green; never skip or delete a failing test)
- Lint: make lint (zero warnings)

Run all three before reporting any task complete, and paste the output.
If a test fails, fix the code, not the test.
```

The closing lines tell Claude to run every check before calling the task complete, to paste what the commands printed, and to repair the code when a test fails while leaving the test alone.